A pharmacy chain's shelf-label proofreader runs on the Claude API, and its developer has spent a week making the test suite trustworthy. The cases are sound, the harness works, cost and latency are measured properly, and the grader scores correctly. She is ready to pay for full runs comparing two prompts.

One question is still open: can this eval see a difference of the size she cares about? An eval can be correct in task design, harness, metrics and grader and still be useless for a decision because it lacks the resolution to show the effect.

She should check this twice: before the first full pass, and again before round 1 of a hillclimb (repeated rounds of changing the system and re-scoring it). Learning after several paid rounds that the eval could never have detected the change is the expensive way to find out.